A backend developer at a shipping firm is adding a route to the company's LLM gateway so that dispatchers can see their own spending in Claude Desktop. He needs to know whose numbers to return for each incoming call.

The route is `GET /api/oauth/usage` under the gateway's base URL, and Claude Desktop calls it with the user's credential in an `Authorization: Bearer` header. His handler reads that credential, finds the matching user, and answers with that person's limits.

His gateway also routes traffic by the headers configured in Claude Desktop. Those configured headers arrive on the usage request from Claude Desktop 19.56994.0 or later, so he can rely on them once devices run that version. Users who authenticate with a static API key or the `x-api-key` auth scheme never trigger the call, because Claude Desktop doesn't request limits for them.